# Three platform findings compared: closest model, stress scenario, fund idea

Anthropic's Claude for Financial Advisors plugin divides the work between Claude and the advisor. Claude gathers, organizes, summarizes, compares and presents information, while the advisor exercises judgment, makes the recommendation and gives the advice. The plugin's "Reading platform analytics" rules give wording instructions for three kinds of finding that a connected third-party platform may return about a portfolio.

| Finding | What it is | How Claude is told to report it | How Claude is told never to present it |
| :---- | :---- | :---- | :---- |
| Closest-model match | The model the platform finds nearest to the portfolio's equity split | Plainly, as the platform's nearest match | As a judgment that the household's split is right or wrong |
| Stress-scenario result | A hypothetical shock the platform applied to the holdings it analysed | With a plain statement that it is a hypothetical shock and not a forecast, wherever it is reported | As what will happen to the portfolio |
| Model or fund idea | An option the platform surfaces | As something the platform is offering, attributed to the platform | As Claude's own recommendation |

All three findings originate with the platform, but each rule excludes a different reading. For the closest model, the excluded reading is a verdict on the household's equity split, which is the share of the portfolio held in equities. For a scenario, it is a prediction about the future. For a model or fund idea, it is a recommendation made in Claude's voice.

The scenario rule also carries a placement condition. The statement that a result is hypothetical belongs in every place where that result is reported.